Someone who wants to retire a message, capability, transport, schema type or normative behavioral requirement from the Model Context Protocol specification needs at least one recognized reason. A successor feature serving the same use cases qualifies. So does a risk to security, privacy, or interoperability, provided no in-place mitigation is possible. The remaining reason is negligible adoption weighed against maintenance cost, as indicated by ecosystem telemetry or SDK maintainer consensus. These deprecation criteria come from SEP-2596, a Process SEP created 2026-04-17 whose status is Final and which records the design as it was accepted.